**Claude 4.x models under Anthropic SDK tracing**

OpenTelemetry tracing in the Anthropic SDK, the stable feature that emits a span per request and per tool use run by the tool runner, supports six Claude 4.x models:

- Opus: `claude-opus-4-8`, `claude-opus-4-7`, `claude-opus-4-6`, `claude-opus-4-5-20251101`
- Sonnet: `claude-sonnet-4-6`
- Haiku: `claude-haiku-4-5-20251001`

Two of the IDs, the Opus 4.5 one and the Haiku 4.5 one, carry a date suffix.